A graduate student wrapping a weather data service wrote the fetch the way he always has, with a call that sits and waits for the reply. A labmate reviewing the code asks whether that is acceptable in a tool server.

According to the mcp-builder skill's Python MCP Server Implementation Guide, in Anthropic's anthropics/skills repository, it is not. The guide says always to use async/await for network requests and I/O operations, and contrasts two versions:

```python
# Good: Async network request
async def fetch_data(resource_id: str) -> dict:
    async with httpx.AsyncClient() as client:
        response = await client.get(f"{API_URL}/resource/{resource_id}")
        response.raise_for_status()
        return response.json()

# Bad: Synchronous request
def fetch_data(resource_id: str) -> dict:
    response = requests.get(f"{API_URL}/resource/{resource_id}")  # Blocks
    return response.json()
```

The synchronous `requests.get(...)` version is marked bad because it blocks. The student should declare the function with `async def`, open `httpx.AsyncClient()` and `await` the call.